**Some months we barely touch the Claude API and other months we hammer it. How does Anthropic charge for that, and where can I watch the numbers?**

Billing follows your actual monthly usage, so a quiet month and a heavy month produce different charges, each reflecting what you used. To follow consumption as it happens, use the usage tracking in the Claude Console at platform.claude.com.

All payments are made in USD. As for how to pay, both credit card and invoicing options exist: standard accounts can use major credit cards, and enterprise customers can arrange invoicing. Payment methods are managed on the Console's Billing page, `platform.claude.com/spending/billing`.